**Q: What's the full set of error types that can explain a paused deployment in the Anthropic Terraform provider's deployments data source?**

The `anthropic_beta_deployments` data source lists 14 read-only error attributes under `items.paused_reason.error.error`, the path that holds the failed run's error:

1. `agent_archived_error`
2. `environment_archived_error`
3. `environment_not_found_error`
4. `file_not_found_error`
5. `mcp_egress_blocked_error`
6. `memory_store_archived_error`
7. `organization_disabled_error`
8. `self_hosted_resources_unsupported_error`
9. `session_resource_not_found_error`
10. `skill_not_found_error`
11. `unknown_error`
12. `vault_archived_error`
13. `vault_not_found_error`
14. `workspace_archived_error`

Five names end in `_archived_error` and five end in `_not_found_error`. The remaining four are `mcp_egress_blocked_error`, `organization_disabled_error`, `self_hosted_resources_unsupported_error` and `unknown_error`.